The project-and-profile pair is how an Enterprise Frontier Safeguards (EFS) platform on Amazon Bedrock keeps its end customers separate. A platform is a company serving Claude to its own customers. Every end customer using EFS gets a dedicated Bedrock project inside the platform's AWS account, and the platform links that project to the customer's user profile in the platform's Anthropic organization. Because the profile identifies the end customer to Anthropic, an issue with that customer can be isolated from the others.